When a Claude skill fires on requests it should have ignored, one known cause is a description that is too generic. The opposite failure, a skill that stays inactive on a relevant request, traces to use cases left out of the description. In both cases the text at fault is the description field of the skill's SKILL.md file. These two warnings, about inappropriate activation and missed activations, come from Anthropic's November 19, 2025 guide "How to create Skills."